**Recipe: counting denied tool calls by cause in Claude Managed Agents (Python)**

A single total of denials hides different problems. On a Claude Managed Agents tool-use event, `evaluated_permission: "deny"` has three documented causes: the `auto` policy (the server evaluates each call) refused with `reason_code: "high_risk"`, it refused with `reason_code: "indeterminate"`, or the agent named a tool that the session does not have enabled. That third kind has no `evaluation` object, which is how the function below spots it. Events are handled as plain dicts.

```python
from collections import Counter

def count_denials(events):
    counts = Counter()
    for event in events:
        if event.get("evaluated_permission") != "deny":
            continue
        evaluation = event.get("evaluation")
        if evaluation is None:
            counts["tool not enabled"] += 1
        elif evaluation.get("type") == "auto":
            code = evaluation["evaluated_permission"].get("reason_code")
            counts[code if code in ("high_risk", "indeterminate") else "other"] += 1
        else:
            counts["other"] += 1
    return counts
```

The function filters on the top-level string and never rechecks the nested `type`. That shortcut is sound because, under `auto`, `evaluation.evaluated_permission.type` always repeats the top-level value. The nested object is opened only for its `reason_code`, which accompanies `ask` and `deny` outcomes.

Both `"other"` branches are deliberate. A client should carry on when an `evaluation.type` or a `reason_code` is new to it, so these events are counted without a failure.

Try it on this input:

```python
sample = {
    "type": "agent.tool_use",
    "name": "bash",
    "input": {"command": "rm -rf /workspace/reports"},
    "evaluated_permission": "deny",
    "evaluation": {
        "type": "auto",
        "evaluated_permission": {"type": "deny", "reason_code": "high_risk"},
    },
}
print(count_denials([sample]))  # Counter({'high_risk': 1})
```

The count says that the server rated this `bash` command high-risk and did not let it run.